Late in the year, a portfolio manager wants to know which client accounts have drifted from their intended mix and where selling at a loss might help a client's tax position. After that he needs to act on what he finds and hand each client an up-to-date report.

The Black Diamond plugin for Claude is listed as supporting all three steps. According to its Claude marketplace listing, users can find rebalancing and tax loss harvesting opportunities, launch rebalance sessions, and run client reports on demand. The plugin therefore goes beyond reading data, since launching a rebalance session and running a report are actions. The manager would connect Claude to Black Diamond, ask in plain language for rebalancing and tax loss harvesting opportunities, launch a rebalance session where one is warranted, and run the client reports when he needs them.